The Railway connector, which lets Claude work directly with a user's Railway workspaces, provides 16 tools. Its Claude marketplace listing gives them in alphabetical order: accept-deploy, create-deployment, create-project, delete-feature-flag, deploy-artifact, get-feature-flag, get-logs, get-status, list-deployments, list-feature-flags, list-projects, list-services, railway-agent, redeploy, set-feature-flag, and whoami. One of them, railway-agent, is a conversational bridge to Railway's own infrastructure agent.